On a hobby astronomy server, Tom wants his Claude Code bot to join one discussion channel and stay out of the rest. He tried pasting in the server's ID and wonders whether that was right.

The Discord plugin for Claude Code lists active server (guild) channels under `groups` in `~/.claude/channels/discord/access.json`. It is an object keyed by channel snowflake, the channel's numeric ID, and not by the guild ID. Tom can find the right value by turning on Developer Mode, right-clicking the channel and choosing Copy Channel ID.

```jsonc
"groups": {
  "846209781206941736": {
    "requireMention": true,
    "allowFrom": []
  }
}
```

Running `/discord:access group add 846209781206941736` enables that channel. Threads inherit their parent channel's opt-in. An empty `groups` object leaves the bot DM-only, active in no guild channel.